Two things shape how a person's Claude projects connect to Claude Duet. The first is visibility: the user picks which of their projects are seen. The second is messaging: a classic project, as opposed to one made with the new version of projects (beta), cannot be messaged. Within those terms, working with projects is something Claude Duet is able to do.